**Report-builder's limit on findings**

The output template of the report-builder skill, part of Anthropic's small-business plugin, limits how many findings Claude puts in a report's chat summary. Findings are the bullets listed under the heading "What stands out", and the rule reads "Three findings maximum." The template gives its reasoning in one line: "A summary with nine bullets is a table with extra steps."